Enablement and training is the third phase of an enterprise Claude Cowork rollout, following technical setup and then change management and launch. Its job is to build the habit of delegation: describing a task, providing context and tools, and coming back to finished work. Without enablement, users may treat Claude Cowork as indistinguishable from Chat, where people prompt back and forth with Claude to work toward an answer together.